To add a new Workspace from the command line, post a JSON body to the Claude API with three headers: the content type, `anthropic-version: 2026-10-21`, and an `Authorization` bearer token.

```bash
curl https://api.anthropic.com/v1/organizations/workspaces \
  -H 'Content-Type: application/json' \
  -H 'anthropic-version: 2026-10-21' \
  -H "Authorization: Bearer $ANTHROPIC_API_KEY" \
  -d '{"name": "Workspace Name", "display_color": "#6C5BB9", "external_key_id": "ekey_01SDCCSbTxrXDpWc1phhtcfK", "tags": {"env": "prod", "team": "platform"}, "user_profile_id": "uprof_01SDCCSbTxrXDpWc1phhtcfK"}'
```

Including `external_key_id` works only where customer-managed encryption keys (CMEK) are enabled for the organization, and the key stays attached permanently. With a user profile attached, every inference request through the Workspace must name that profile. The call shown is the beta Create Workspace endpoint.